# Case study: a beta conversation audited in TypeScript and replayed in Java

A team tests prompts against Claude's beta Messages API with two tools. A TypeScript script lists the block types in each saved message, and a Java job resends the conversations. Both tools moved to the SDKs for API version `2026-10-21`, where `BetaMessageParam` is a union of user, assistant and system message types.

**The TypeScript script (`@anthropic-ai/sdk` v1).** It assumed that content was an array whenever it wasn't a string:

```typescript
const types =
  typeof message.content === "string" ? [] : message.content.map((block) => block.type);
```

Content on a `BetaMessageParam` can also be `undefined`, so the fix tests for the array itself:

```typescript
const types = Array.isArray(message.content) ? message.content.map((block) => block.type) : [];
```

A helper parameter typed `BetaMessageParam["content"]` had picked up `undefined` as well. The helper only handles user and assistant content, so its parameter became `BetaMessageContentParam`.

**The Java reader (SDK v3).** Java signals the same possibility through its return type. In beta, `content()` returns `Optional<BetaMessageContentParam>`, since a system message can lack content, while non-beta code gets a `MessageContentParam`. Calls to `role()` stayed as written. Calls to `_role()`, `_content()` and `_additionalProperties()` moved behind `asUser()`, `asAssistant()` or `asSystem()`, which return the class for the role.

**The Java sender.** The methods that add lists of content blocks have one name for beta and non-beta code in v3:

| v2 names | v3 name |
| --- | --- |
| `addUserMessageOfBlockParams`, `addUserMessageOfBetaContentBlockParams` | `addUserMessageOfContentBlockParams` |
| `addAssistantMessageOfBlockParams`, `addAssistantMessageOfBetaContentBlockParams` | `addAssistantMessageOfContentBlockParams` |

The new names apply to the builders of `MessageCreateParams`, `StructuredMessageCreateParams`, `MessageCountTokensParams` and `BatchCreateParams.Request.Params`.